Halting a coding agent partway through a build requires its session ID, found in a comment on the GitHub issue that the agent is working on. That ID is passed to a Makefile target as `SESSION_ID`:

```bash
make stop-session SESSION_ID=<session-id-from-issue-comment>
```

The monitoring notes in CLAUDE.md of the archived riv2025-long-horizon-coding-agent-demo give `make stop-session` for this purpose.